A freight logistics company runs a shipment-tracking agent for two regional teams, one on Claude Platform on AWS and one on Claude Models on Google Cloud (Anthropic managed). The platform engineer keeps two hand-written setup scripts and wants to know which pieces both teams could declare in Terraform.

The Anthropic Terraform provider supports these resources, and any data sources they have, on both platforms:

* `anthropic_workspace`
* `anthropic_external_key`
* `anthropic_telemetry_destination`
* `anthropic_beta_agent`
* `anthropic_beta_environment`
* `anthropic_beta_vault`
* `anthropic_beta_vault_credential`
* `anthropic_skill`
* `anthropic_beta_memory_store`
* `anthropic_beta_memory`

Both platforms also accept `anthropic_beta_skill`, `anthropic_beta_telemetry_destination`, `anthropic_beta_workspace`, `anthropic_compliance_settings`, and the `anthropic_models` data source. Each `beta_` type calls a beta API. The tracking agent, its environment, its vault and its memory store all have types on this shared list, so both teams can manage them with the same resource types.